You have a Model Context Protocol (MCP) server on the open internet and want Claude to use it without a tunnel. Three options cover this. For work through the Messages API, there is the Messages API MCP connector. For an agent on Claude Managed Agents, there is the Claude Managed Agents MCP connector. Inside claude.ai, you add a custom connector. These direct connections depend on the server being internet-reachable; one that can't have a public endpoint needs an MCP tunnel instead (a research preview on Claude Platform).